**The cream went away after I told Claude Opus 4.8 to drop it, but now every page shares some other color scheme. Why no variety?**

That is the usual result of a generic instruction. Phrases like "don't use cream" or "make it clean and minimal" tend to move Claude Opus 4.8 from its default warm cream look to a different fixed palette. You have traded one consistent style for another, and the runs still resemble each other.

An explicit spec works reliably, because Claude Opus 4.8 follows such specs precisely. State what you want in concrete terms, for example:

```text
Color palette should stay within this range:
#E9ECEC, #C9D2D4, #8C9A9E, #44545B, #11171B.
```

If you want different directions across runs, have the model propose several options before building and let the user pick one.